`anthropic-workspace-id` is a request header meant for Claude API keys that are not scoped to one workspace. Its value is a workspace id of the form `wrkspc_...`. The Go SDK sets it at the client level, through `option.WithHeader` from the `github.com/anthropics/anthropic-sdk-go/v2/option` package, passed as an argument to `anthropic.NewClient`.

```go
client := anthropic.NewClient(option.WithHeader("anthropic-workspace-id", "wrkspc_..."))
```